**Q: I've always thought of "Claude Code on Google Cloud" as meaning Vertex AI. Now someone mentions an Anthropic-managed option. Are there two?**

Yes, Claude Code has two Google Cloud options, and they differ in who operates the service.

Google Cloud (Google managed) is the one you know. Google operates it as part of Google Cloud's Agent Platform, which was formerly called Vertex AI. You select it by setting `CLAUDE_CODE_USE_VERTEX`.

Google Cloud (Anthropic managed) reaches the Anthropic-operated Claude API through your Google Cloud project. You select it by setting `CLAUDE_CODE_USE_ANTHROPIC_GOOGLE_CLOUD`.

Check which offering you have before planning around a feature, since availability isn't identical. GitHub Actions, for example, works on the Google-managed offering and not on the Anthropic-managed one.